**What `system:serviceaccount:inference:*` admits**

`system:serviceaccount:inference:*` is a wildcard value for `subject_prefix` in a Claude API Workload Identity Federation (WIF) rule for Amazon EKS. Its final `*` turns the check into a prefix match, so tokens for any Kubernetes service account in the `inference` namespace qualify. Choose it only when all of those accounts should map to one Anthropic service account. In every other case, write the exact `system:serviceaccount:<namespace>:<name>` value and leave the `*` out.